In its first step, the growth-pulse skill from Anthropic's Small Business plugin tells Claude to dispatch all connector calls in parallel, as a single batch. The file `reference/data_sources.md` maps each metric to the tool that supplies it. The skill's reasoning is that serial pulls become "a wait nobody sits through twice." When a data source errors or is missing, Claude records that and continues, since the skill is designed to be useful on one connector and excellent on six.